A new workflow run in Claude Managed Agents (beta) comes with a new dynamic workflow, the plan the agent writes for a run's phases and threads. Having the agent repeat the work therefore does not bring back the workflow of an earlier run. For this reason the message that asks an agent to print its workflow ends with "Do not start another run."